Pulling the plug looks like a one-line job to the sysadmin at a natural history museum. Two hosts let curators ask Claude about the specimen database, and one is leaving.

Each host runs an install, its own copy of the tunnel stack, for a Claude Enterprise MCP tunnel. Removing one install takes seven steps, in this order:

1. Find out which installs share the certificate authority (CA).
2. Move the CA if added hosts stay.
3. Test a remaining install.
4. Stop the departing install.
5. Revoke its tokens.
6. Revoke its CA if nothing else uses it.
7. Delete its credentials.

The shutdown comes fourth, after the CA check and the test. Step 2 applies only when removing a first host while keeping added hosts that use its certificate. For the last install, remove the tunnel instead.